# Design note: what a subject-pinned rule trusts in Claude Tag

With federated agent access, Claude Tag signs in to your systems with an identity token, and the token's subject names the agent making the request. You can write rules that list exact subjects, whether in an AWS trust policy, a Google Cloud attribute condition, an IAM grant, a VPC Service Controls rule, a gateway, or an authorization server. This choice has three consequences.

**The list needs upkeep.** Agents multiply as people start conversations. A new channel usually brings a new agent, each group DM brings one, and so does each direct message from a member who has no Claude account. Until the new subject is on the list, the rule turns that agent away. Users see a connection that works elsewhere fail in the new place, with `injection failed` from an AWS role, Google Cloud identity, or authorization server, or a 401 or 403 from a gateway or Google API.

**One subject isn't always one channel.** A public channel shared across workspaces in an Enterprise Grid is a case where a new channel doesn't get an agent of its own. Once a public channel is shared inside the Grid, other sessions can use its agent ID, including sessions in other public channels shared the same way. A rule pinned to that subject accepts tokens from every one of those sessions, so it can't be read as a grant to a single channel.

**Every addition needs a prefix check.** Before a subject goes into any rule, compare its beginning with the organization's **Subject prefix**:

```
wimse://identity.anthropic.com/org/<your organization ID>/agent/
```

A subject that doesn't start with this string, containing your own organization ID, must stay out of the rule.